**Parsing organization kinds safely**

A parser that accepts only three fixed strings for an organization's kind has two gaps. A claude.ai organization on a plan other than Enterprise or Team is reported as `null`, and Anthropic can introduce new values later. Give both cases one shared fallback branch, then match `claude_enterprise` for the claude.ai Enterprise plan, `claude_team` for the claude.ai Team plan, and `claude_platform` for Claude Console. The field being parsed is `organization_type`, returned by List organizations in the Claude Compliance API.